**Q: Setting `defer_loading` makes a tool invisible to the preserved-thinking check for good, right?**

Only until something names it. The Claude API's preserved-thinking check matches each replayed thinking block against the system prompt, tools and earlier messages that produced it, on Claude Fable 5.1/5.2, Mythos 5.1/5.2, Opus 5.5+, Sonnet 5.5+ and Haiku 5.5. It skips a `defer_loading` tool as long as no tool result, tool-search result or `tool_addition` has named that tool. After any one of those three names it, the exemption ends and differences in the tool count as edits. The `prefix_diff.py` script applies the same condition when it compares consecutive request bodies.